Over several releases, a document-analysis service has collected a list of opt-in flags that its HTTP wrapper attaches to every Claude API call. Now the team is moving to Claude Sonnet 5.6 and wants to know which of these beta headers can go.

Coming from Claude Sonnet 4.5, Claude Sonnet 4, or Claude Haiku 4.5, remove two that Claude Sonnet 5.6 doesn't need: `context-1m-2025-08-07` and `interleaved-thinking-2025-05-14`. The second is unnecessary because adaptive thinking on Claude Sonnet 5.6 runs between tool calls automatically.

If the starting model is Claude Sonnet 4, delete two more: `output-128k-2025-02-19` and `token-efficient-tools-2025-02-19`. That makes four removals from Claude Sonnet 4 and two from either 4.5 model.

One header gets a replacement instead: swap `fine-grained-tool-streaming-2025-05-14` for `eager_input_streaming: true` on each user-defined tool that needs it.